A trivia game shows only Claude's hints on screen, yet a player opened the browser's network panel and found the model's tool call that fetched the answer. The server was passing the reply along with this line from the Claude TypeScript SDK:

```typescript
return new Response(stream.toReadableStream());
```

That relay forwards every event in the stream, thinking and tool calls included. Rendering only `.on("text")` in the page changes what is displayed, but the other events have already reached the browser.

When users shouldn't see them, the server should send only the text. It can pick text out of a `client.messages.stream({...})` stream with `stream.on("text", ...)`, which provides just the new string, or by keeping `content_block_delta` events whose `delta.type` is `text_delta`. The full relay remains suitable for a product where showing thinking and tool calls is fine.